Consultants at a software shop keep many checkouts side by side on one laptop, and Claude sometimes picks up code from a neighboring folder that has nothing to do with the task. Their administrator can keep it focused with **Block reads outside working directories**, on the **Capabilities** page under **Organization settings > Desktop 3P** in the Enterprise Admin Console. In Claude Code in the terminal, the setting has two effects. Claude's file tools can't read files outside the session's working directories. Bash commands are treated differently: when a command names a path outside those directories, Claude Code asks the developer before running it instead of blocking it outright. A consultant who sees that prompt decides whether the command goes ahead.